**Bluenote and Claude: reported results compared with stated aims**

Anthropic's customer case study of Bluenote, a company that builds Claude-powered AI agents for life sciences, contains both results that it reports as achieved and aims that look ahead.

**Reported results**

- Bluenote's agents accelerate the production of regulatory and compliance documents by 50-75%.
- Scientists using the agents parse complex protocols and execute their analyses 10x faster.

**Stated aims**

- *Scope.* Bluenote's CEO and Founder, Fatima Sabar, said that the company envisions itself as "a deeply embedded layer of intelligence that supports life sciences from discovery through development and delivery, and evolves alongside the science itself."
- *Outcome for patients.* The case study sketches a future in which AI augments the expertise of people, medical breakthroughs arrive sooner, and those breakthroughs reach the people who need them most. It presents this as a vision.

**How the two are linked**

The case study connects the speed figures to the vision with an argument about scientists' time: "Every hour saved from administrative tasks is an hour that scientists can dedicate to innovation."

Sabar credits the Anthropic partnership with letting Bluenote pursue capability and rigor together. In her words, "Partnering with Anthropic means we can bring the most advanced AI capabilities into life sciences operations—while holding to the highest standards of accuracy, traceability, and quality." She gave a similar reason for choosing Claude in the first place, citing deep alignment around reliable and responsible AI in a field where the bar for accuracy, traceability, interpretability, and data provenance is extremely high.